An executive assistant marks an email about an office move as restricted, then asks Claude to search the whole mailbox for "relocation." The results show that email's subject and sender, and she reports it to IT as a bug.

Her company uses sensitivity label blocking (beta, Claude Enterprise plans), which keeps content with chosen Microsoft Purview labels from Claude. In the Microsoft 365 connector, searches of SharePoint, OneDrive, or a whole mailbox leave out blocked items when Microsoft's search index holds the label. Until the index holds it, a search can return a blocked file's name, or a blocked email's subject, sender, recipients, and date.

Labeled email in Sent Items and Drafts might also still appear in a search of the whole mailbox. For a proper test, IT can use a labeled email sent from another account and allow a few minutes after labeling.